A help desk lead watches tickets pile up overnight, while down the hall a sales director complains that reps spend afternoons updating records. Both wonder what other companies actually hand to AI.

Anthropic's case study on Workato lists how Workato's customers connect Claude to their business systems. On the sales side, sales and revenue operations teams have Claude summarize account activity, update CRM (customer relationship management) records, and prepare quotes and proposals in real time. For IT service management, teams deploy Claude-powered agents that handle service tickets and perform basic diagnostics before escalating to humans, which the case study says significantly reduces response times. In the IT case, the agent takes the first pass and escalates to people afterward.